Re-testing amended migration rules on the same files "only proves the patch", so the second pass uses fresh files weighted toward the changed sections and repeats the pilot under the new rules. A section re-amended twice halts the pass early, as it needs a human decision and not a third wording. A full pass delivers the amendment queue, adherence findings and the delta between rounds. The Claude Code Migration Kit triggers this re-round when `prompts/03-stress-test.md` is pasted again and finds round-1 artifacts in `migration/stress-test/`, bypassing the settings check and file selection.